**Forum answer: "My cited extraction request to the Claude API fails with a 400"**

> I send a lease to `claude-opus-5-6` through the Messages API as a `document` block with `"citations": {"enabled": True}`, and I set `output_config.format` so the rent and end date come back as JSON. The API rejects the call. What am I missing?

Nothing is wrong with your schema. You have combined two features that exclude each other. Citations (pointers from Claude's claims to supporting passages in your documents) cannot share a request with structured outputs. Once any user-provided document has citations on, whether it is a `document` block or a `search_result` block, adding `output_config.format` produces a 400 error. Switching to the deprecated `output_format` parameter gives the same result.

The cause is the shape of the reply. A cited answer weaves citation blocks between pieces of text, and a strict JSON schema leaves no room for that. This conflict does not extend to prompt caching, token counting or batch processing, all of which work with citations.

Drop the format parameter and describe the layout in your prompt instead. This pattern, written for a document reading "The grass is green. The sky is blue.", shows the idea:

```text
Extract these fields from the document: grass_color, sky_color.
Answer with one line per field in the form "field: value", and cite the document for each line. After the colon, write only the value, with no explanation or quotation.
```

Replace the field names with your own, such as `monthly_rent` and `end_date`, and turn the returned lines into structured data in your code.

Resist the tempting shortcut of writing "Return only a JSON object, no other text" in the user or system prompt. The API accepts that request without complaint, but the response might include few citations or none.